**Q: A colleague's notes on Zoom Windows Meeting SDK login errors show "Bitrthday" in code 13's name. Is it really spelled like that, and what are the other codes from 7 up?**

That spelling is how the name appears in the partner-built Zoom plugin's troubleshooting guide (anthropics/knowledge-work-plugins, SDK v6.7.2.26830): 13 is `LoginFail_Need_Bitrthday_ask`, meaning date-of-birth information must be provided. The others from 7 up are:

- 7 `LoginFail_SMSCodeError`: SMS verification code error
- 8 `LoginFail_SMSCodeExpired`: SMS verification code expired
- 9 `LoginFail_PhoneNumberFormatInValid`: phone number format invalid
- 10 `LoginFail_LoginTokenInvalid`: login token is invalid
- 11 `LoginFail_UserDisagreeLoginDisclaimer`: user disagreed with the login disclaimer
- 12 `LoginFail_Mfa_Required`: MFA is required
- 100 `LoginFail_OtherIssue`: other issue

The list jumps from 13 straight to 100.